Three colleagues at a research hospital share a lunch table: one spends his days pipetting, one writes analysis pipelines, and one works on clinical studies. The bench scientist has never opened an AI tool and assumes that any training on the subject is meant for the programmer.

All three belong to the audience of AI Fluency for Scientists (beta) on Claude Academy. The course is written for working scientists in the life sciences, and it names bench, computational and clinical scientists alike. It requires no AI experience, so the bench scientist can begin without preparing first and can take the same course as his computational and clinical colleagues.